# Worked example: a black self-view in a Zoom Video SDK web app

Suppose a developer writes, "My camera preview is black in Video SDK." The Zoom plugin, a partner-built Claude plugin in the anthropics/knowledge-work-plugins GitHub repository, has a Video SDK triage intake reference whose five steps can turn this message into a usable report. In order, they are platform and UI choice, session basics, auth (signature/JWT), symptom bucket, and logs with a minimal repro.

The platform question comes first. The choices are `web`, `react-native`, `flutter`, `ios`, `android`, `windows` and `linux`, and this developer answers `web`. The same step asks whether the app uses the UI Toolkit, `@zoom/videosdk-zoom-ui-toolkit`, or a custom UI built on direct SDK APIs. The developer reports a custom UI.

After the session basics and auth questions, the fourth step classifies the symptom. A black preview belongs with "video not rendering / self-view black". The reference says that this is often a matter of browser or device permissions or of lifecycle ordering, so those are the two leads to follow, though neither is certain. Had the developer described freezing, latency or poor performance, the reference's note would have been that browser differences matter.

The fifth step collects evidence. The developer is asked for minimal steps that reproduce the black preview and for SDK logs, a topic for which the reference cites `general/references/sdk-logs-troubleshooting.md`. Since the platform is `web`, the request also covers the browser, the OS and any console errors. Whether SAB/crossOriginIsolated is configured is asked only if it is relevant.